`files.upload`, under the `client.beta` namespace of the `@anthropic-ai/sdk` TypeScript package, accepts a read stream in its `file` field and returns an object whose `id` identifies the upload. In Claude Managed Agents (beta), this call comes before session creation whenever the agent needs an input file, because the session refers to that file by `file.id`.

```typescript
import Anthropic from "@anthropic-ai/sdk";
import fs from "fs";

const client = new Anthropic();

const file = await client.beta.files.upload({
  file: fs.createReadStream("data.csv"),
});
console.log(file.id);
```